Position-level analysis is part of the Analyze phase in Claude Academy's portfolio performance review workflow. The example prompt has Claude examine individual holdings in three ways. Claude ranks the holdings by YTD (year-to-date) performance and identifies any laggards. It works out which positions beat or missed earnings expectations in the last quarter. It also assesses relative valuation by comparing each stock's forward P/E (price-to-earnings) ratio to that stock's 5-year average.